**Annotated listing: a Python function that pairs extracted values with Claude API citations**

When a Messages API prompt asks for one "field: value" line per field from a citations-enabled document, the answer arrives as several `text` blocks. For a plain text document reading "The grass is green. The sky is blue.", a request to `claude-opus-5-6` can return an uncited `"grass_color: "`, a cited `"green"`, an uncited `"\nsky_color: "` and a cited `"blue"`. The function below accepts that `content` array as a list of dictionaries.

```python
def parse_fields(content, wanted):
    lines = [{"text": "", "citations": []}]
    for block in content:
        if block["type"] != "text":
            continue
        for i, part in enumerate(block["text"].split("\n")):
            if i > 0:
                lines.append({"text": "", "citations": []})
            lines[-1]["text"] += part
            if part:
                lines[-1]["citations"] += block.get("citations") or []
    found = {}
    for line in lines:
        if ":" not in line["text"]:
            continue
        name, value = (s.strip() for s in line["text"].split(":", 1))
        if name in wanted:
            found[name] = {"value": value, "citations": line["citations"]}
    incomplete = [f for f in wanted
                  if f not in found or not found[f]["value"] or not found[f]["citations"]]
    return found, incomplete
```

*First loop.* Blocks are consumed in order, each newline opens a fresh line, and a block's citations go to every line that received some of its text. This covers both possibilities: a cited block holding only the value, and one holding the complete line.

*Second loop.* Lines lacking a colon are ignored. The rest split at the first colon only, so a value like `9:30` survives. Unrequested names, such as a closing note, are dropped.

*The `incomplete` list.* The API promises neither a value nor a citation for each field, so the caller must check.

Each stored citation here has type `char_location`, with `cited_text`, `document_index`, `document_title`, `start_char_index` and `end_char_index`. Counting starts at 0 and the end is exclusive: `green` points to 0 through 20, and `blue` to 20 through 36.